Query rates, deviation rates, enrollment rates and monitoring findings are four metrics that a study team tracks over time and reviews at its meetings. Queries arise when the system finds out-of-range or inconsistent data, and the electronic case report form (eCRF) runs automated range, consistency and logic checks. Deviations from the protocol are all tracked, and those that recur lead to corrective and preventive actions, known as CAPA. These measures are among the quality control procedures that Anthropic's clinical-trial-protocol skill, in anthropics/healthcare on GitHub, sets out for Section 10.8.